**Troubleshooting: Claude's results don't match what you need**

**Symptoms.** The problem can run in either direction. Claude may fall short, with missed instructions, unfinished work or quality below your standard. Claude may also deliver too much, with longer waits, longer answers or extra work that you never requested.

**Controls.** Both kinds of problem are addressed from the model menu, which sits next to the send button. It holds two settings.

- *Model* sets the level of capability. You can go up to a larger model such as Opus or Fable, or down to a less capable one such as Sonnet.
- *Effort* tells the selected model how hard to work. At higher effort, Claude thinks longer, makes more tool calls and checks more of its work before it answers. At lower effort, Claude takes a quicker, more direct pass and returns sooner.

**Procedure.**

1. Reread your prompt and look over your attached files before touching any setting. Confirm that they gave Claude what it needed.
2. Change effort, and leave the model alone for now. Higher effort brings more thinking and checking, and lower effort brings a faster, more direct reply.
3. Look at the new result. If it still isn't right, change the model.

Adjusting a single setting at a time is what lets you tell which change made the difference. If you alter model and effort together and the output improves, you cannot know which one helped.

**If your default is Sonnet.** Some plans and organizations start users on Sonnet. The sequence is the same in that case: start on Sonnet, raise effort first, and move to a more capable model if the result is still not good enough.